**A teammate says the bash commands in the Claude API orchestration mode example run on Anthropic's servers, so my home folder can't be touched. True?**

That's mistaken. In this Python example, the bash tool executes model-written commands directly on your machine, and no sandbox sits between those commands and your system. Orchestration mode, a session-level switch that makes the model fan work out to parallel subagents by default, increases the exposure: several of those agents run at the same time, up to `MAX_CONCURRENT = 10`.

Pick a directory and an environment that you are comfortable exposing to those commands before you start the script. If you plan to adapt the example for anything beyond local experimentation, add sandboxing first.